A wine shop's pairing assistant answers from tasting notes that a Claude prompt generates in bulk. The developer regenerated the notes three times without touching the prompt, and the scores landed further apart than any single rewording could plausibly move them.

The `/claude-api hillclimb` workflow, which improves a Claude app against a fixed eval, offers two fixes when no-change rebuilds vary this much. The first is to build each variant K times and compare build-pooled means: every prompt version produces several sets of notes, each set is scored, and the averages across builds are compared. The second is to move the lever closer to the score, so that the thing being tuned isn't separated from the measured result by a stochastic generation step.

Asking the test questions more often against one set of notes is not a fix, because extra reps over one build can't see build variance.